**Why regulatory-legal citations may be flagged as unverified**

Every citation gets an unverified flag in the regulatory-legal plugin when no research tool is connected. With a tool in place, citations are verified against a current database. Connecting one is done under Settings → Connectors in Cowork, or in Claude Code by authorizing at a skill's prompt, and the recommended time is ahead of the first digest or gap check. Claude is instructed to give this advice by `/regulatory-legal:cold-start-interview`, the setup skill in Anthropic's claude-for-legal repository.